**I inherited a Python service that sets `region = "global"` and builds an `AnthropicVertex` client. What am I looking at, and does that region value matter if we migrate to Anthropic managed?**

That's a client for Claude Models on Google Cloud (Google managed), pointed at the global endpoint. The pattern looks like this:

```python
from anthropic import AnthropicVertex

project_id = "MY_PROJECT_ID"
region = "global"

client = AnthropicVertex(project_id=project_id, region=region)
```

The value matters because it tells you which kind of endpoint the service uses today. Code on a multi-region or regional endpoint has an extra migration task: checking which location Claude Models on Google Cloud (Anthropic managed) uses. Your service is on the global endpoint, but look through any other services you plan to move, and do that location check for each one that uses a multi-region or regional endpoint.